Filament spools at a 3D printing shop have product codes that follow an obvious pattern, and the developer worries that an assistant could assemble a plausible code for a color the shop never stocked.

The shopping agent in Claude for commerce, an open-source blueprint for commerce agents on Claude, closes that path. A cart write is accepted only for a product ID that a catalog tool or an order tool returned during the same session. A guessed code fails that test, and so does an ID from last week's conversation until a catalog or order tool returns it again.

A matching rule governs what the agent says. Products, prices, availability, and store terms are stated only from tool results in the conversation. If a shopper asks whether teal filament is in stock, the answer has to come from a tool result.